**Getting a proposed next step from a scripted run**

Mei is building an internal tool that runs Claude Code non-interactively and shows the output on a web page. She wants a "what next?" button, and her workaround is a second prompt that asks for follow-up ideas.

Claude Code can produce these itself as prompt suggestions, but in print mode (`-p`) it doesn't generate them by default. Mei adds `--prompt-suggestions` together with the stream-json output flags:

```bash
claude -p "<prompt>" --output-format stream-json --verbose --prompt-suggestions
```

Claude Code then emits a `prompt_suggestion` message after each turn that generates one, and her tool can read it from the stream.

Her code has to cope with the message being absent. The generator skips very short conversations and cold prompt caches in print mode too, so a single short `-p` query can emit no suggestion at all.